Marta teaches an evening programming course. One of her students brings her code from an LLM that calls a function the library does not have, and another shows a pattern that the library deprecated. She wants to explain why this happens and what can reduce it.

The Context7 listing in the Claude marketplace describes this as a common problem with LLMs: their training data goes out of date, and outdated data leads to hallucinated APIs, meaning invented functions or interfaces, and to deprecated code patterns. According to the listing, Context7 addresses it by not relying on stale information. It pulls current documentation straight from source repositories and delivers version-specific docs and code examples into the prompt. Marta can tell her students to install the plugin and add "use context7" to prompts that need current documentation.